Samuel runs IT for a law practice with a Claude Enterprise organization. He tries to remove an old access group by script, and the request comes back with status 400. His script treats every 400 the same way and prints "bad request".

The Claude API's beta Delete RBAC Group endpoint (`DELETE /v1/organizations/rbac_groups/{rbac_group_id}`, where RBAC means role-based access control) has two specific error codes that arrive with HTTP status 400: `rbac_group_grants_owner_access` and `rbac_group_owner_access_unconfirmed`. Samuel finds the code by reading `error.details.error_code` in the response body. He updates the script to compare that value with both strings and to print whichever one matched next to the group's ID. Because the general HTTP errors are also possible on any method, he keeps a default case for responses that match neither code. This endpoint serves Claude Enterprise organizations only.